Thousands of hotel guest reviews sit in a Databricks table, written in several languages. Amara, an analyst for the hotel group, has to translate them, sort them by topic, gauge whether each is positive or negative, and produce short summaries.

Databricks has built-in AI Functions for tasks like these, and the `databricks-ai-functions` skill in the Databricks plugin for Claude is about using them. The functions it covers include `ai_classify`, `ai_extract`, `ai_summarize`, `ai_mask`, `ai_translate`, `ai_fix_grammar`, `ai_gen`, `ai_analyze_sentiment`, `ai_similarity`, `ai_parse_document` and `ai_prep_search`.

Four of those names line up with Amara's list: `ai_translate` for the languages, `ai_classify` for the topics, `ai_analyze_sentiment` for the tone, and `ai_summarize` for the summaries. The skill is included when she adds the Databricks plugin from the Claude plugin marketplace.